**Claude asked "Shall I deploy?" and ended its turn. My loop then sent the finished test output, and Claude called the deploy tool. A `user` message came in between, so is that a yes?**

No. With async tools on the Claude API, the `user` message that you send after `end_turn` to deliver late results (the delayed output of a call first answered with `"status": "running"`) has the `user` role, but it holds tool output. Nobody approved anything in it, so don't count it as the user's approval of a risky call such as a deploy or a payment.

Claude's response to that message can call tools or end the turn again, so expect either one. Enforce any approval or check in your own code before you run the risky tool.